**17/18 solved, 0 false positives, 2 novel proofs**

Seventeen problems solved out of a set of 18 drawn from the International Mathematical Olympiad (IMO) and Putnam of 2025, with 0 false positives and 2 novel proofs found along the way: those are the validation results claimed for a solver that uses adversarial verification. They are reported in the README of math-olympiad, Anthropic's Claude Code plugin for competition math.